A company has its own procedures and field-specific know-how that it wants Claude to draw on, and it needs a way to deliver them. Someone working in claude.ai can add the package in settings. A developer can instead upload it with the Skills API, or build it in Claude Code. In all three cases, the self-authored bundle of instructions, metadata and optional resources is a custom Skill, one of the two kinds of Agent Skills.